A calendar MCP server is an optional connector for the Common Room plugin, the partner-built plugin in the `anthropics/knowledge-work-plugins` repository. Connecting it is the second of the plugin's three setup steps, and the only one marked optional. With it connected, call prep and weekly briefings look up meetings automatically. The skills involved are `call-prep` and `weekly-prep-brief`; when no calendar is connected, both ask the user for meeting details instead.